**Speeding up workflows with many independent tool calls**

Some Claude tool-calling workflows contain several operations that don't rely on each other's results, such as adding 50 days and adding 100 days to the same date. Running them through separate, sequential calls, as some versions of Claude often do, is less efficient than requesting them together. A significant efficiency gain is possible when a developer using Claude with Amazon Bedrock provides a tool that invokes multiple other tools at once, an approach called the batch tool pattern.